**Q: I came across a `mods/` folder in the anthropics/claude-code repository on GitHub. What is a "mod", and how is it different from an ordinary plugin?**

A mod is a Claude Code plugin whose behaviour lives in a hooks module. That module has a single entry, `register(on, options)`, and it hooks the engine's events with functions of the form `($, e, next)`.

Seven mods ship inside Claude Code: `sec-default`, `diff`, `telemetry`, `agents-md`, `privacy`, `hipaa-default` and `easel`. The `mods/` folder in anthropics/claude-code is the source code for those seven, published as it is built into the binary. When you read `mods/diff`, for example, you are reading the code of the `diff` mod that ships inside Claude Code.